Shift swaps at a climbing gym are arranged in Slack, and the developer of its rota tool wants an agent to work there through Slack's tool server. So far the server's address and token sit together in one PHP array.

Claude Managed Agents connects to such an MCP server through three separate pieces. With the Claude PHP SDK (1.0.0+, `beta` namespace), the agent holds two of them:

```php
mcpServers: [
    BetaManagedAgentsURLMCPServerParams::with(name: 'slack', url: 'https://mcp.slack.com/mcp'),
],
tools: [
    BetaManagedAgentsMCPToolsetParams::with(mcpServerName: 'slack'),
],
```

The declaration gives a name and URL with no auth, and the MCP toolset refers to the server by that name. Both are arguments of `$client->beta->agents->create()`. Piece three is a vault, which stores credentials for the server's URL. It attaches to the session: `$client->beta->sessions->create()` receives `vaultIDs: [$vault->id]`. The token therefore belongs in the vault.